Priya leads security for a logistics company whose staff recently started using Claude. Her team already runs a stack of monitoring and review tools, and she wants Claude's data to show up in those same tools so analysts can work where they always do.

The Claude Compliance API is the route for this. In its Claude changelog, Anthropic announced that the Compliance API has over 100 integrations. IT and security teams can now send Claude data to over 100 security and compliance tools they already use. The announcement applies to two kinds of account: Claude Enterprise and the Claude Platform, which the changelog lists as the API account type.

For Priya, the practical step is to check whether her existing tools are among those integrations, and which of the two account types her company has.